**When the participation options are missing**

Two situations hide the **How Claude participates** options for a Slack channel in Claude Tag. In the first, Claude hasn't joined the channel yet. In the second, the channel is shared across workspaces that all belong to the same Claude organization, where Claude uses only that organization's defaults. Where the options would be, on the Configure page or the channel's admin settings page, you instead read "@-mention Claude in this channel to activate".